Two options in the Anthropic TypeScript SDK set time limits for Claude API calls: `timeout` and `streamIdleTimeout`. Each takes milliseconds, and each can be placed on the client or on a single request. The first bounds one attempt of a request and defaults to 10 minutes. The second applies to a stream that has already started, failing it when no data has arrived for the given period. Its default is 5 minutes, and `null` removes that limit.

```typescript
const client = new Anthropic({
  timeout: 60 * 1000, // 1 minute for each attempt
  streamIdleTimeout: null // no idle limit on started streams
});
```

On Node.js, `fetch` keeps a separate 5-minute limit of its own.